# Upgrade checklist: what the Anthropic SDK for Rust removed, and what came with it

Work through this list when moving a project from version 0.1.0 up through 0.4.0.

**Version 0.2.0 (2026-12-16): deprecated beta header values, a breaking change**
- [ ] Search requests for these eight values and delete them: `message-batches-2024-09-24`, `prompt-caching-2024-07-31`, `pdfs-2024-09-25`, `token-counting-2024-11-01`, `token-efficient-tools-2025-02-19`, `extended-cache-ttl-2025-04-11`, `cache-diagnosis-2026-04-07`, `ce-user-management-2026-07-13`.
- [ ] Treat `files-api-2025-04-14` and `skills-2025-10-02` as exceptions. They select the beta response shapes, so pass them as strings until you have followed the Files API and Skills migration guides.

**Version 0.3.0 (2026-12-18): webhook events**
- [ ] Delete references to the five webhook events that this release removed because they were never sent.
- [ ] Account for the new values from the same release: the `schema_compilation_rate_limit_exceeded` error code, and `none` for Workspace `safeguards_storage`, meaning zero data retention.
- [ ] Decide whether reporting code should use two other additions, namely Claude Science in the product filter of the usage and cost reports, and connector file upload and download counts in user analytics.

**Version 0.4.0 (2026-12-21): an Admin API endpoint**
- [ ] Remove calls to the endpoint that deletes Admin API keys, which this release took out of the SDK.
- [ ] Note that support for Academy enrollments was added in the same version, should the project need it.